Client-side fallback is beta middleware in the Claude SDKs that resends a refused Messages API request to the next model in a list you configure. Every retry it makes is its own request, charged at the prices of the fallback model that receives it. The refused request that came first is sometimes billed as well. The middleware does redeem fallback credit on your behalf, which keeps a cached conversation from being charged as a second cache write.